No API will tell a developer that a given claude.ai project is limited to devices its users registered as trusted. That limit, available for projects in the new projects experience, is trusted-device protection. Anyone working with the beta project tag endpoints should know two things about it: any tags on the project stay in place while it is protected, and the set of protected projects can't be discovered programmatically.